**What data does Zoom send when someone uninstalls my app? I'm writing the handler and need the field names.**

Zoom sends an `app_deauthorized` webhook, which only public apps receive. The zoom-oauth skill in the partner-built Zoom plugin (anthropics/knowledge-work-plugins) shows this example:

```json
{
  "event": "app_deauthorized",
  "event_ts": 1740439732278,
  "payload": {
    "account_id": "ACCOUNT_ID",
    "user_id": "USER_ID",
    "signature": "SIGNATURE",
    "deauthorization_time": "2019-06-17T13:52:28.632Z",
    "client_id": "CLIENT_ID"
  }
}
```

At the top level are `event`, `event_ts` and `payload`. Nested inside `payload` are five fields: `account_id`, `user_id`, `signature`, `deauthorization_time` and `client_id`. A handler therefore reads the user's ID from `payload`, not from the top level.